**Telling Claude's text apart from its tool requests in Kotlin**

Deciding whether a query is finished comes down to checking Claude's reply for tool requests. The example Kotlin client for the Model Context Protocol (MCP, version 2025-11-25) walks through `response.content()`, saves any text for display in `finalText`, and collects requested tools in `toolUses`, a list of `ToolUseBlock`. An empty list means the answer is complete, so `processQuery` returns `finalText.joinToString("\n")`. The two checks that drive the sorting are `isText()` and `isToolUse()`.

```kotlin
response.content().forEach { block ->
    when {
        block.isText() -> finalText.add(block.text().get().text())
        block.isToolUse() -> toolUses.add(block.toolUse().get())
    }
}
```